`anthropic_effective_spend_limits` is a data source in the Anthropic Terraform provider, which installs from the source address `anthropics/anthropic` and is in public beta. It reports the spend limits that are in effect for members of an Anthropic organization, together with their spend, and returns the results as rows in a read-only list named `items`. Because the provider is beta pre-release software, breaking changes may require updates to a configuration.

```hcl
terraform {
  required_providers {
    anthropic = {
      source = "anthropics/anthropic"
    }
  }
}

data "anthropic_effective_spend_limits" "all" {}
```